A missing Claude mark settles very little. Claude marks its output in two ways: an imperceptible watermark woven into text by supported models, and a Content Credential (signed C2PA provenance metadata) attached to supported file types. When detection finds neither, the content may still have been generated or processed by AI, including by Claude. Heavy editing, a very short passage, stripped file metadata, or a platform, feature or file type without support for that marking type can each leave Claude-generated content with no detectable mark.